**The BAA acceptance record**

The record of acceptance for Anthropic's Business Associate Agreement (BAA) is emailed to the address entered during account setup of Claude Models on Google Cloud (Anthropic managed). One additional recipient can be entered before you accept, provided the address shares the domain of the setup address. That option is unavailable when the setup address uses a public email provider. Where any workspace has a customer-managed encryption key, the email might not be sent, so download the BAA from the **HIPAA compliance** card in the Claude Console once you have accepted.